**Worked Example: Keeping a Manual and a Ledger Out of the Prompt (Claude API)**

Suppose an agent has a 17,000-token prompt, and the team wants to add a long policy manual and a ledger of paid claims that would bring it to 200,000 tokens. A Claude Cookbook test from November 2, 2026 gives an estimate of the delay. It timed one-token replies to new prompts with nothing cached and kept the fastest of three runs:

| Model | 17,066 tokens | 100,002 tokens | 199,994 tokens |
|---|---|---|---|
| Opus 5.5 | 0.52s | 0.74s | 0.96s |
| Sonnet 5.5 | 0.44s | 0.74s | 0.94s |
| Haiku 5.5 | 0.50s | 0.76s | 1.02s |

The jump from the first column to the last was about half a second on all three models, roughly a quarter of a second per 100,000 tokens. Pasting in both sources would add about that much to an uncached call, though latency changes with service conditions.

The alternative is to give the model a narrower way to reach each source.

**The manual.** Provide a tool that returns only the pages or fields a task needs. A question about one policy limit then brings in the relevant pages, and the rest of the manual never enters the context.

**The ledger.** Tabular data suits the code execution tool. With the ledger mounted as a CSV, the model queries it in a sandbox, and only the code it writes and the output of that code reach the context.

Both changes can add an extra call or more tokens downstream. The team should run its eval on the pasted version and the narrow-access version and compare accuracy and wait times.